**Does a shared email combine the two accounts?**

Using one email address for a Claude plan and for Claude API access can suggest that there is only a single account behind both. There are in fact two, and each runs on its own. The plan, whether free, Pro, Max, Team, or Enterprise, belongs to the Claude account, and API access comes through the Claude Console account. Anthropic permits the common address while keeping the operation of these accounts independent.